A workspace override, in Claude Platform's Rate Limits API, is a value stored for one limiter type on one rate limit group of a workspace. The API doesn't reject an override that exceeds the organization's limit for that same type. It stores the number as sent and then enforces whichever of the two values is lower. To see the organization's figure, read `org_limit` in the response. The entry below would be stored, yet 800,000 output tokens per minute is what applies. Overrides can't be set on Claude Platform on AWS.

```json
{
  "type": "output_tokens_per_minute",
  "value": 900000,
  "org_limit": 800000,
  "source": { "type": "workspace" }
}
```